**Running a Managed Agents agent as an AWS IAM role**

To have an agent in Claude Managed Agents (beta, header value `managed-agents-2026-04-01`) run as an AWS IAM role instead of the default Anthropic-managed service account, the role's ARN is supplied at creation in the `POST /v1/agents` body. The ARN, limited to 2048 characters, goes in `role_arn`, paired with `type: "aws_role"`. Together they form the value of Create Agent's `execution_identity` parameter.

```json
{
  "model": "claude-opus-5-5",
  "name": "Agent runner",
  "execution_identity": {"type": "aws_role", "role_arn": "arn:aws:iam::123456789012:role/my-agent-runner"}
}
```